# How to join a Zoom Video SDK session and draw video on the web

These steps follow the custom video guide in the partner-built Zoom plugin for Claude, found in Anthropic's knowledge-work-plugins repository.

**1. Connect and start media.** Import `ZoomVideo` from `@zoom/videosdk`, create a client, initialize it, join, and then obtain the media stream, the object that starts and renders media.

```javascript
import ZoomVideo from '@zoom/videosdk';

const client = ZoomVideo.createClient();
await client.init('en-US', 'CDN');
await client.join(topic, signature, userName, password);

const stream = client.getMediaStream();
await stream.startVideo();
await stream.startAudio();
```

**2. Draw your own video.** After `stream.startVideo()`, call `stream.renderVideo` with an element, a user ID, width, height, x and y offsets, and a quality level from 1 to 4. The guide takes the local ID from `client.getSessionInfo().userId`.

```javascript
await stream.renderVideo(
  document.querySelector('#my-video'),
  client.getSessionInfo().userId,
  1280, 720,  // width, height
  0, 0,       // x, y offset
  3           // quality (1-4)
);
```

**3. Draw other people as they arrive.** Subscribe to `user-added`, loop over its payload, and render only users whose `bVideoOn` is true. Remote participants get 640x360 at quality 2.

```javascript
client.on('user-added', (payload) => {
  payload.forEach(async (user) => {
    if (user.bVideoOn) {
      await renderParticipantVideo(user.userId);
    }
  });
});

async function renderParticipantVideo(userId) {
  const container = createVideoContainer(userId);
  await stream.renderVideo(container, userId, 640, 360, 0, 0, 2);
}
```

**4. Let users pick hardware.** Device lists come from `ZoomVideo.getCameras()`, `ZoomVideo.getMicrophones()` and `ZoomVideo.getSpeakers()`. Changing devices happens on the stream, through `stream.switchCamera(deviceId)` and `stream.switchMicrophone(deviceId)`.